"No gap" describes a Docker Compose procedure for changing a Claude Enterprise MCP tunnel on a single host without interrupting service. It works by overlap. You start a second Compose project from the directory that the first one uses, the first keeps serving meanwhile, and you stop the first only at the end.

Not every install qualifies. The tunnel has to be below its tunnel client limit. `docker-compose.yaml` may define only `setup`, `mcp-proxy` and `tunnel-client`, with no `name`, `networks`, `ports`, `container_name` or named volume. The MCP servers can't use the first project's Docker network.